**Q: I'm looking through Anthropic's claude-tag-plugins repository on GitHub. Where is the HubSpot endpoint list, and is there anything to know before I use it?**

The repository's hubspot plugin includes a skill called hubspot-api, and that skill's `references/api.md` file is a HubSpot CRM API endpoint reference. It covers object CRUD, search, batch calls, default properties, associations, pipelines, owners, lists and more. Request setup is not in that file: the bearer header, the `hsapi()` helper and the timeline from v3/v4 to date-based versions are in the skill's `SKILL.md`, under Request setup. The reference opens with one warning, which is not to mix `v3`/`v4` path forms and date-based path forms in a single workflow.